Cache read pricing in Claude's prompt caching falls into three tiers, each a percentage of the model's base input price. The general rate is 10%. Claude Opus 5.6, Claude Opus 5.5, Claude Sonnet 5.6 and Claude Sonnet 5.5 are charged 5%. Claude Fable 5.2, Claude Mythos 5.2, Claude Fable 5.1 and Claude Mythos 5.1 are charged 2.5%.